**"Remove from your organization" and "Remove from your team"**

"Remove from your organization" and "Remove from your team" are examples of the option that removes an organization's custom connector from Claude for everyone. A custom connector links Claude to a remote MCP (Model Context Protocol) server. The option is in the three-dot menu on the connector's row in Organization settings > Connectors. Team and Enterprise Owners and Primary Owners can use it. On Enterprise plans, so can people with a custom role that includes Manage access to Libraries.